A consultant is scoping several requests for a client, each about one Zoom product. For each he must decide whether to begin with Zoom's agent tools or with direct code.

The partner-built Zoom plugin for Claude gives an order of preference in the MCP availability notes of its `zoom-general` skill. When a request is product-specific and MCP coverage exists for that product, it goes to that MCP product surface first. Otherwise, the REST or SDK skills are used for a deterministic implementation. Both conditions matter for the first branch. A Whiteboard-specific MCP request, for instance, has a route in `zoom-mcp/whiteboard`. Where the consultant finds no MCP coverage for a product, he turns to skills such as `zoom-rest-api`. The skill also cautions that Zoom-hosted MCP access is evolving.